**Q: We moved our Claude Managed Agents setup to a self-hosted sandbox. Should I still look to API tracing for the tool spans?**

Look to the Anthropic SDK instead. In a Managed Agents self-hosted sandbox, your own sandbox executes the tools, so the OpenTelemetry spans for those tools are emitted by the SDK and not by the API.

The component that emits them is the environment worker, which runs the tools in your sandbox. In the Python, TypeScript, and Go SDKs, the worker produces one span for every tool it runs and one for every request it sends. Each work item gets a single `anthropic.environment.work` span, and the tool and request spans for that item are grouped beneath it.